**Q: To get the sub-agents in Deal Desk, do I need to pass a different agent ID or flip a multiagent option when I create the session?**

No. In Anthropic's Deal Desk workshop for Claude Managed Agents, every session uses the same agent, `ids.agent`, at its latest version. Multiagent mode is switched on by running a provisioning script instead:

```bash
bin/enable-multiagent.sh
```

That script adds the roster of sub-agents as a new version of the agent. Because session creation always points at the latest version, sessions created after the script runs pick up the roster automatically, and the code in the session-creation route needs no change.